An async chatbot backend records the request ID of every Claude call and then reads the message. Since its developer, Karim, upgraded the Anthropic Python SDK from 0.x to v1, the request ID still prints correctly, but the variable that should hold the message holds a coroutine.

Karim uses `.with_raw_response`, which gives access to response metadata such as headers. On the async client in v1 it returns an `AsyncAPIResponse`, whose `parse()`, `read()`, `text()` and `json()` are coroutines and must be awaited. Metadata is still plain attribute access, which explains why the header worked:

```python
response = await client.messages.with_raw_response.create(...)
print(response.headers["request-id"])
message = await response.parse()
```

The missing piece was the `await` before `response.parse()`. His command-line scripts that use the sync client need no such edit, because `response.parse()` is unchanged there.